**We run Claude Fable 5 at its default effort for web research and document deliverables. What is the default buying us over `medium`?**

In Anthropic's measurements on similar work, nothing measurable. With Claude Fable 5 on four benchmarks (WideSearch, DeepWideSearch, BrowseComp and GDPval), `medium` effort matched the default's accuracy at about 70% to 87% of its cost, and the default showed no measurable gain on any of the four. That amounts to a saving of roughly 13% to 30%. Going further down to `low` did cost something: 1 to 3 points, for a third to a half off the cost per task. These findings are specific to Claude Fable 5 and those benchmarks, so compare the effort levels on a sample of your own tasks before switching.